Acknowledging an event should depend on its current state, with no condition on what the client saw earlier. In a Claude Managed Agents UI, the assumption that a first sighting is always `null` leaves three types pending forever: `user.define_outcome`, `user.custom_tool_result` and `user.tool_result`, which arrive already timestamped. A two-branch TypeScript test avoids this, where `onQueued` (pending) and `onProcessed` (acknowledged) are the app's own functions:

```ts
if (event.processed_at == null) onQueued(event.id)
else onProcessed(event.id, event.processed_at)
```

The only input to the decision is the event's `processed_at` value.